The CDK stack of the Long-Horizon Coding Agent demo (anthropics/riv2025-long-horizon-coding-agent-demo) attaches policies to the AgentCore execution role, an IAM role whose name it receives through this option:

```bash
-c agentCoreRoleName=<ROLE_NAME>
```

On a fresh AWS account no such role exists yet. According to the project's `LEARNINGS.md`, this made the first deploy fail, and the rollback that followed left an orphaned ECR repository behind. The notes call it an IAM role and CDK chicken-and-egg problem.